**We've got Workload Identity Federation working for our `inference` namespace, and now a team in another Kubernetes namespace wants Claude API access too. My plan was to loosen the existing rule a bit so it covers both. Sound okay?**

Leave the existing rule as it is. Each namespace should have its own federation rule and its own Anthropic service account. A federation rule matches a pod's projected token and targets an Anthropic service account, so the new team needs a second rule that points at a second account. Pin its `subject_prefix` to the full `system:serviceaccount:<namespace>:<name>` value and require an `audience`. That team's pods then set the new `fdrl_...` ID in `ANTHROPIC_FEDERATION_RULE_ID` and the new `svac_...` ID in `ANTHROPIC_SERVICE_ACCOUNT_ID`.